EUR-Lex, at `https://eur-lex.europa.eu/`, carries publications of the EU's Official Journal. The Regulatory Source Catalog for reg-feed-watcher, a skill in Anthropic's claude-for-legal regulatory-legal plugin, recommends it for tracking regulations and directives in their final form. It can be reached in two ways: a webservice, which needs a free key, and RSS by search. The catalog's URLs were verified as of May 2026 and may change.